**Is the system prompt useful for debugging?**

*I've always treated the system prompt as the place for task rules and tone, nothing more. A teammate says it can help debug our Claude Managed Agents research agent. How would that work?*

Your teammate is describing a recommended technique for Managed Agents (beta): add logging instructions to the agent's system prompt so that the agent summarizes what it did and what it found. For a research agent, the added text could read:

```text
After finishing a task, summarize what you did and what you found.
```

Use that summary alongside the other debugging checks. Look for `session.error` events, which are how a session reports errors, and review tool results, because failed tools often account for odd behavior.